**Q: My MCP tool publishes a strict input JSON schema. Doesn't that mean any arguments that match it are valid, so validation errors basically can't happen?**

No. Matching the schema doesn't guarantee passing your server's checks. SEP-1303, a Final Model Context Protocol (MCP) proposal created 2025-08-05, makes the point with a flight booking tool. The tool's input JSON schema can describe the format rule for a departure date, a regex for dd/mm/yyyy. It cannot express the programmatic check that the date must be in the future.

A model can therefore send a correctly formatted date that passes JSON schema validation and still have the server reject it for being in the past. SEP-1303 proposes returning such failures as Tool Execution Errors (tool results with `isError: true`) so the model sees why. The current MCP specification is authoritative over this historical record.